Anthropic's site safety list is what Claude in Chrome and the built-in browser in Claude Desktop on third-party (3P) check website addresses against. When a checked site is on the list, Anthropic records the site's host name, its category on the list, whether the check was sent as a signed-in user, and the time. This record comes in addition to the basic safety check logs, and it contains no account ID, organization ID, or IP address.